`getErrorCode()` in the PHP SDK returns the error code of an error event, an error that the Claude API places in a stream that is already running. Other Claude API SDKs expose the same value under names that follow their own conventions. Go calls `ErrorCode()`, Rust calls `error_code()` and Java calls `errorCode().orElse(null)`. TypeScript reads `errorCode`, C# reads `ErrorCode` and Python reads `error_code`. Not every error event has a code.